At a newsroom that uses agents to crunch election spreadsheets, an engineer has edited `cma-values.yaml` so that sandboxes run under `runc`, the standard container runtime. The file is saved, and he needs to push the change to the Kubernetes cluster that hosts self-hosted Claude Managed Agents.

On an existing install, he changes to the top directory of the archive for his server's release and updates the sandbox chart:

```bash
helm upgrade cma kubernetes/chart --namespace cma -f cma-values.yaml --wait
```

On Amazon EKS, this upgrade removes the `gvisor` class, so he should first be finished with the sessions that use it.

A first install follows a different order. He saves `cma-values.yaml`, stops before the last `helm install`, completes the `runc` setup, and then runs the same command with `install` in place of `upgrade`:

```bash
helm install cma kubernetes/chart --namespace cma -f cma-values.yaml --wait
```